**Q: What does a search request look like in Canopy, and what comes back?**

According to the Canopy build plan in Anthropic's archived riv2025-long-horizon-coding-agent-demo repository, a request is validated by the Zod `SearchQuerySchema`. It takes a non-empty query string `q`, an optional `projectId`, a `type` of `'issues'`, `'projects'` or `'all'` (default `'all'`) and a `limit` from 1 to 50 (default 20). The response, `SearchResultSchema`, holds separate arrays of `issues` and `projects`, each defaulting to empty, plus a numeric `total`.

```typescript
export const SearchQuerySchema = z.object({
  q: z.string().min(1),
  projectId: z.string().uuid().optional(),
  type: z.enum(['issues', 'projects', 'all']).default('all'),
  limit: z.number().int().min(1).max(50).default(20),
});

export const SearchResultSchema = z.object({
  issues: z.array(IssueSchema).default([]),
  projects: z.array(ProjectSchema).default([]),
  total: z.number(),
});
```